A data analyst already writes simple prompts comfortably. Browsing an older Anthropic course, she wants to see what it treated as the middle tier of skills, between the basics and the hard material.

In Anthropic's Prompt Engineering Interactive Tutorial, that tier is the Intermediate level, which has four of the course's 9 chapters. Chapter 4 is Separating Data from Instructions. Chapter 5 is Formatting Output & Speaking for Claude. Chapter 6 is titled Precognition (Thinking Step by Step), and Chapter 7 is Using Examples. Each one pairs a lesson with a set of exercises.

The README intends them to be taken in order, after Beginner Chapters 1 to 3 and before the Advanced level opens at Chapter 8. She should keep in mind that `anthropics/prompt-eng-interactive-tutorial` is no longer maintained and was written for models that have been retired.